**Q: I keep seeing "External Storage" in the Claude API's beta organization endpoints. Is that extra disk space Anthropic hosts for us?**

No, the bucket is yours. In the Claude API, External Storage is a storage bucket that lives in your organization's own cloud account. Anthropic writes inference data into that bucket from each Workspace the storage is attached to, so a bucket attached to several Workspaces receives inference data from every one of them.

The API represents such a bucket as a `BetaExternalStorage` object. In the example response of the beta Activate External Storage method, the object's `provider_config` describes an AWS bucket by its `account_id`, `bucket_name` and `region`.